For a retrospective on a database migration, a tech lead at a restaurant-reservations company wants every Claude Code conversation that touched the work. Half the team ran Claude Code on their laptops, and the rest started it in the cloud.

The laptop half is straightforward. A Claude Code session run on a user's own machine, signed in with a Claude Enterprise account, comes back from the Compliance API's local session endpoints. The call uses a Compliance Access Key carrying `read:compliance_user_data`.

The other half mostly stays out of reach. Claude Code cloud sessions are returned by neither the local session endpoints nor the remote session endpoints, even though the remote family handles other cloud work. The exception is a cloud session that belongs to a project in the new projects experience, where coverage is in beta.